**Three moments when a supervised agent should speak**

Someone overseeing a Claude Fable 5.1 agent benefits from text at three points: one line of intent at the start, brief notes during the work, and a recap at the end. The recap should cover findings, actions, and next steps, complete enough for a reader who opens only the last message. For human-in-the-loop work such as pair programming, these updates can be requested with a short system prompt line stating when to write to the user and what to include.